A platform lead notices that in three incidents running, someone had to copy stack traces into Slack by hand because @Claude couldn't reach the error tracker. She wants to know how to end this, and when to raise it.

According to the README of the `claude-tag-oncall` plugin (`anthropics/claude-tag-plugins`), the durable fix is a workspace admin adding an agent connector, an admin-configured credential that Claude holds, for that tool. The request belongs in `oncall-init`, the setup skill, run in the team's monitoring channel where alerts land day to day. It should come while nobody is under pressure, never in the middle of an incident. She can re-run setup with "@Claude update the oncall setup".

Meanwhile, in an incident channel, the `incident-init` skill still says which data it's missing and how someone present can paste it.